**Working with a MakeBox CRM location from Claude**

Someone who wants Claude to work with a customer relationship management (CRM) location through MakeBox MCP can find a plugin for that in the Claude marketplace. The stated condition is that the location be authorized. Contacts, calendars, sales opportunities, setup and team seats are among the topics its components cover. That plugin is called AI CRM by MakeBox.